**When programmatic tool calling helps latency on the Claude API**

*Question:* My agent makes long runs of mechanical tool calls with nothing to think about between them. Would programmatic tool calling help, and should I use it for every tool job?

**Answer:** Your long mechanical runs are the case it fits. With programmatic tool calling, Claude writes one script that makes all the calls, and the model isn't sampled again until the script finishes. The condition is that the run needs no reasoning in between. Don't apply it everywhere, though, since it carries a fixed overhead. Two kinds of job gain little: one made of a few small calls, and one where each call depends on reading the previous result. Time it against your current loop on an eval.